**Where is the tool for routines, and why doesn't my session have it?**

*I remember Claude Code having "routines". A teammate says there's a tool for managing them, but it doesn't show up in my TypeScript Agent SDK session.*

Routines are now called cloud scheduled tasks: scheduled and triggered Claude Code runs that are hosted in the cloud. The tool that manages them is `RemoteTrigger`, which also backs the `/schedule` command.

Check three conditions if it's missing:

- The session has to be authenticated with a claude.ai account, on a plan that has cloud scheduled tasks enabled.
- Your organization's `allow_remote_sessions` policy must not be off, because the tool is absent when it is.
- On Claude Code v2.1.227 or later, the tool is also absent if an Owner has turned off scheduled tasks for the organization.